The Service Specific Terms are one of two sets of terms that apply to signing in with Claude, the Claude Platform feature that lets people log in to an application with a Claude account. The other is the developer's own agreement with Anthropic, for example the Commercial Terms of Service. Both apply because the feature is a Beta Service, which means prerelease software. During the beta its endpoints, parameters, and behavior can change, and it might not be suitable for production use.